**The four outcomes of a batched request in the Claude Go SDK**

A batch submitted to the Message Batches API does not succeed or fail as one unit. Each Messages API request inside it has an outcome of its own, and the Go SDK represents that outcome as one of four concrete types. Given one `result` from a finished batch, the expression `result.Result.AsAny()` exposes the concrete value for a type switch.

| Type | Meaning for the caller |
|---|---|
| `anthropic.MessageBatchSucceededResult` | A message is ready to read. |
| `anthropic.MessageBatchErroredResult` | An API error is attached. |
| `anthropic.MessageBatchCanceledResult` | The request was canceled. |
| `anthropic.MessageBatchExpiredResult` | The request has to be resubmitted. |

```go
switch r := result.Result.AsAny().(type) {
case anthropic.MessageBatchSucceededResult:
    for _, block := range r.Message.Content {
        if text, ok := block.AsAny().(anthropic.TextBlock); ok {
            fmt.Println(result.CustomID, text.Text)
        }
    }
case anthropic.MessageBatchErroredResult:
    fmt.Println(result.CustomID, r.Error.Error.Type, r.Error.Error.Message)
case anthropic.MessageBatchCanceledResult:
    fmt.Println(result.CustomID, "canceled")
case anthropic.MessageBatchExpiredResult:
    fmt.Println(result.CustomID, "expired")
}
```

Success requires a second unwrapping. `r.Message.Content` is a list of content blocks, and the assertion to `anthropic.TextBlock` picks out the ones whose `Text` field holds the reply.

Errors sit two levels down, at `r.Error.Error`, which has a `Type` and a `Message`. When the type is `"invalid_request_error"`, the request itself needs correcting before it is sent again.

Each branch prints `result.CustomID`, the identifier the caller assigned at submission. Results arrive in any order, and this ID is what ties an outcome to its request.